Agent Proxy, the proxy that connections from Claude Tag (Claude in Slack) cross to reach a host, carries HTTP and HTTPS only. A protocol that isn't HTTP can't cross it to any host. SSH is one example, and a database's native wire protocol is another. An admin therefore can't add a connection for those protocols. If the service exposes an HTTP API, the admin can add a connection for that API instead.